The finance script behind a meditation app's journaling companion has a hand-written lookup that guesses which slice of Claude API spend belongs to which kind of token. Its author suspects output dollars are being divided by input counts.

No guessing is needed with the Usage and Cost Analytics API. Adding `group_by[]=token_type` to `GET /v1/organizations/analytics/cost` splits the amounts (in cents) by kind of token, and every `token_type` value is the name of a field in the `GET /v1/organizations/analytics/usage` response. Usage rows hold `uncached_input_tokens`, `cache_read_input_tokens`, `cache_creation.ephemeral_5m_input_tokens`, `cache_creation.ephemeral_1h_input_tokens` and `output_tokens`.

So the script reads a cost row's `token_type`, finds the usage field of that name, and divides the amount by that count. Both reads cover one range and are also grouped by `model` and `service_tier`, so each division stays within one model and tier.